Three teams at a publishing house share the same complaint: manuscript analysis requests to Claude die partway through long thinking. All of them call the LiteLLM gateway's `/chat/completions` route. OpenAI-format routes like this one drop the empty events that the Claude API sends to keep a stream open while Claude thinks, which can lead to a timeout.

One remedy is enough, and each team can choose whichever it controls:

* The editing team owns its client code, so it raises the client's timeout.
* The marketing team is rewriting its integration anyway, so it moves to LiteLLM's `/v1/messages` route.
* The rights team can't touch its client but runs its own LiteLLM proxy, so it opens the proxy's configuration file and sets `sse_keepalive_ping_interval_seconds` to `15` under `litellm_settings`.

The fix matters even for a team that never shows thinking summaries to its users.